**Q: I'm fairly new to this and my team builds phone and messaging apps on SignalWire. Is there anything in the Claude marketplace meant for that?**

Yes. The Claude marketplace lists a plugin called SignalWire, at claude.com/marketplace/plugins/signalwire. Its purpose is building applications on SignalWire, and it names four kinds: voice, messaging, video, and AI agent applications. A team doing phone and messaging work falls under the first two, and the same plugin also applies if the project later adds video or an AI agent. The listing's description opens this way: "Build SignalWire voice, messaging, video, and AI agent applications".